A project-management bot on Claude Sonnet 5.5 reaches an issue tracker through the MCP connector on the Claude API. The developer resends assistant turns verbatim, builds her system prompt and tools once, and only appends messages. She asks whether that is enough to keep Claude's earlier reasoning valid.

With the MCP connector, one more step is required. Claude Sonnet 5.5 has preserved thinking, so requests that return thinking blocks get a prefix check, which compares the `system`, `tools`, and earlier messages that came before each block. Her practices are the three habits of an append-only integration, and they normally leave nothing to change as long as nothing rewrites requests in transit. Code that uses the MCP connector must also pin each server's tool list. She should do this for the issue tracker and for every other MCP server the bot uses.